You open **Share** on a plugin you made in claude.ai or the Claude desktop app, and you can take people off the access list but can't put new people on it. This happens when member-to-member sharing is off for your Team or Enterprise organization, or off for the role you hold, and it lasts until an Owner enables sharing. The share dialog announces this state with the words "Direct sharing is turned off for your organization".